Weekdays at 9am is written `0 9 * * 1-5` in the schedule of a Claude Managed Agents deployment. Reading left to right, the five POSIX cron fields are minute, hour, day-of-month, month and day-of-week. Sunday can be given as either 0 or 7, since the last field ranges over 0-7. The Anthropic Terraform provider returns such a string as `schedule.cron.expression` in its `anthropic_beta_deployment` data source.